# Worked example: reading one workspace rate-limit entry

The Claude API's beta List Workspace Rate Limits endpoint (`GET /v1/organizations/workspaces/{workspace_id}/rate_limits`) might answer as below. The numbers are illustrative, and the bracketed strings are placeholders.

```json
{
  "data": [
    {
      "group": {
        "id": "<group id>",
        "display_name": "<display name>",
        "type": "model_group"
      },
      "limits": [
        {
          "org_limit": 1000,
          "source": { "type": "workspace" },
          "type": "requests_per_minute",
          "value": 400
        }
      ],
      "models": ["<model name>", "<model alias>"],
      "rate_limit_id": "<rate limit id>",
      "type": "workspace_rate_limit",
      "workspace_id": "<workspace id>"
    }
  ],
  "next_page": null
}
```

At the top level sit `data` and `next_page`. Each object in `data` is a `BetaWorkspaceRateLimit`, one per group, with six fields: `type`, `group`, `limits`, `models`, `rate_limit_id` and `workspace_id`. The entry's `type` never varies from `"workspace_rate_limit"`.

Two IDs anchor the entry. `workspace_id` identifies the workspace that it applies to, and `rate_limit_id` is the `id` of the organization's RateLimit entry that it applies to.

Since `group.type` is `"model_group"`, `models` is an array of the model names that these limits govern, aliases included. For any other group type it would be `null`. The array reflects the models that this workspace can access, so another workspace may show a different list.

Inside `limits`, each item has four fields. Its `type` names the limiter, here `requests_per_minute`; another example is `input_tokens_per_minute_cache_aware`. The `value` of 400 is the workspace's figure, and `source` says where it comes from. The `org_limit` of 1000 is the organization's figure for the same limiter type, given for reference, and it would be `null` if the organization had configured none.